# Annotated listing: two user turns and a possible pause

The Python program below uses the Anthropic SDK with Claude Sonnet 5 as the executor and `claude-opus-5-6` as the advisor, the model that the executor consults through the advisor tool (beta). It does not enable Resumable Messages and defines no client tools.

```python
client = anthropic.Anthropic()

tools = [{"type": "advisor_20260301", "name": "advisor", "model": "claude-opus-5-6"}]
messages = []


def send():
    response = client.beta.messages.create(
        model="claude-sonnet-5",
        max_tokens=16000,
        betas=["advisor-tool-2026-03-01"],
        tools=tools,
        messages=messages,
    )
    messages.append({"role": "assistant", "content": response.content})  # (A)
    return response


for text in ["Design a retry queue in Go.", "Now add a dead-letter list."]:
    messages.append({"role": "user", "content": text})  # (B)
    response = send()
    while response.stop_reason == "pause_turn":  # (C)
        response = send()
```

**(A)** The whole of `response.content` goes into the history, `advisor_tool_result` blocks included, with nothing edited. `claude-opus-5-6` returns its advice as the encrypted `advisor_redacted_result` variant. On the following request the server decrypts it and renders the advice into the executor's prompt. The line would be identical for an advisor model that returns plaintext.

**(B)** A follow-up is one more user message, and the call that sends it has the same arguments as the first call.

**(C)** `pause_turn` can arrive while an advisor call is still pending: the response then holds the advisor's `server_tool_use` block and no matching `advisor_tool_result`. Line (A) has already stored that assistant message with the block intact, so resuming is a plain resend with the same tool and beta header. No user message or `tool_result` block is added. The API runs the waiting call and the executor's turn continues in the new response. The check is a `while` loop because a resumed turn can pause again.